`doc-draft` is a block in the html-plan plugin (GitHub repository anthropics/claude-plugins-community) that holds long text the reader should edit. It takes `id` and `label` attributes, and whatever the reader changes comes back as a diff. Like `doc-flow` and `doc-tree`, it is meant only for cases where none of the main blocks fits.

```html
<doc-draft id="copy" label="The failure notice">
<script type="text/plain">
We tried 3 times. It is in Scheduled.
</script>
</doc-draft>
```